Claude 3.5 Sonnet, the judge in the recorded run of the Claude Cookbook's "Retrieval augmented generation" guide (July 2, 2024), rejected an answer about specifying the API key because of a faulty code sample. The answer's TypeScript example used OpenAI's SDK syntax instead of Anthropic's. The judge acknowledged that the Python example was accurate and that the general concept was present, yet it marked the whole answer incorrect.